Of all the Claude calls in a brewery's inventory app, only one feeds the weekly purchase order, and its .NET developer wants that reply checked for the right shape as soon as it comes back. The other calls can keep working as they do today.

The Anthropic C# SDK offers the `ResponseValidation` option, which checks upfront that a response is well-typed. Without it, a rare mismatched response raises `AnthropicInvalidDataException` only when the property is directly accessed. For the purchase-order call alone, turn it on through `WithOptions`:

```csharp
var message = await client
    .WithOptions(options =>
        options with { ResponseValidation = true }
    )
    .Messages.Create(parameters);
```

The shared client keeps its own settings, because `WithOptions` does not affect the original. Should the brewery later want the check everywhere, the client-wide form is:

```csharp
AnthropicClient client = new() { ResponseValidation = true };
```